**Deliverables of the earnings-analysis skill**

The summary template of the earnings-analysis skill, in Anthropic's anthropics/financial-services repository, lists what accompanies a finished earnings update and how the report file is named. The updated XLS financial model is the only optional item:

```
Deliverables:
✓ 8-12 page earnings update report (DOCX)
✓ 8-12 embedded charts
✓ Updated estimates with old/new comparison
✓ Complete sources section with clickable hyperlinks
✓ [Optional: Updated XLS financial model]

File: [Company]_Q[X]_[Year]_Earnings_Update.docx
```